**policy-lookup in the human-resources plugin: slash command only?**

No, there are two ways in. The explicit form of this skill from Anthropic's human-resources plugin is:

```
/policy-lookup $ARGUMENTS
```

Here `$ARGUMENTS` stands for the policy topic you want, such as PTO, benefits, travel or expenses. The skill's description also lists ordinary questions as triggers, including "what's our PTO policy", "can I work remotely from another country" and "how do expenses work". Beyond those three examples, any plain-language question about benefits, travel, leave or handbook rules is meant to trigger it, so an employee does not have to remember the command name.